When a request with a deliberately broken user profile ID succeeds, the Claude API isn't reading the ID on that code path. When it fails with a `400` and an identical request using a real `uprof_` ID then succeeds, attribution to the end customer is getting through. For an overall percentage, ask your Anthropic account team how many of your end-customer requests carry an ID. Neither check needs a usage report, and `not-a-profile` serves as the broken value.